**I assume a forked thread is a blank slate, so I should paste the whole backstory into my prompt, right?**

No, that isn't necessary. A thread created with the `!fork` command in Claude Tag (Claude in Slack) starts with the original thread as background, so nobody has to explain the situation again. Your prompt, which is required, can simply say what Claude should do next:

```text
@Claude !fork draft a fix plan for the bug we discussed
```

Claude's opening message in the new thread also links back to the original, so readers can look at the earlier discussion themselves. Send the command from inside a thread that Claude is part of; forking works only from threads in public channels.